A platform engineer at a logistics firm has created an ECDSA P-384 key in Azure Key Vault. He knows that publishing under his domain in the official MCP Registry (in preview) needs a DNS entry containing the public key, and he is stuck on how to get the text of that entry.

The login command prints it for him. He runs the Azure Key Vault form of DNS login in his server project directory:

```bash
mcp-publisher login dns azure-key-vault --domain="${MY_DOMAIN}" --vault "${MY_KEY_VAULT}" --key "${MY_KEY_NAME}"
```

This first attempt displays the public key as an "Expected proof record", shaped like this:

```text
${MY_DOMAIN}. IN TXT "v=MCPv1; k=ecdsap384; p=${PUBLIC_KEY}"
```

He copies that record into DNS as a TXT record on the domain's apex (such as `example.com`), waits for it to propagate, and runs the very same `mcp-publisher` command a second time to log in.